Priya runs a small tutoring company and wants a bot to sit in on Zoom lessons, but she has no wish to handle audio and video streams herself. She only wants Zoom to produce and host the finished recordings. Her developer asks how much of the job belongs to the bot.

The Meeting SDK Bot (Linux) guide in the Zoom plugin, found in the partner-built section of the anthropics/knowledge-work-plugins repository, divides the work. When the requirement is Zoom-managed cloud recording instead of raw media capture, the Meeting SDK, which lets a bot join as a visible participant, is used only for the joining bot. The recording workflow goes to the plugin's API and webhook skills: the REST API creates the meeting with `auto_recording` set to `cloud` and later fetches the files, and a webhook reports when the recording is complete.